**Field notes: a half hour with the developer of a Claude ticket classifier**

Goal of the session: find inputs for an eval of a support-ticket classifier that calls the Claude API. The app does not record transcripts, so production logs were unavailable.

**An old test file turned up.** It lists inputs with expected labels. Reading it could not show whether those inputs still resemble real traffic or who produced the labels, so both questions went to the developer directly, including which model wrote the labels if a model did. Reply: humans wrote the labels, but the product has changed and the inputs are dated.

**Moved to complaints.** Without logs, the next source is bug reports, support tickets and "this went wrong" examples. Asked whether a channel or tracker collects them. The team has a chat channel where misrouted tickets get posted. Those cases go in first, since inputs that drew a complaint are often the most valuable.

**Collected examples from memory.** Requested five to ten off the top of the developer's head and received seven. Most were unusual tickets the developer remembered well, which fits the known skew of hand-written cases toward the salient over the frequent. This source ranks third, behind logs and bug reports, and is treated as a seed.

**Prepared for synthesis.** To fill out the set, picked four of the real examples (the target is three to five) and asked for a sentence on difficulty. The developer's answer: "A hard ticket mentions billing but is really about login." Synthesized cases will vary those four examples along that line instead of being invented from the system prompt alone.